**One switches off, the other won't**

Mei, a backend developer, notices two items in Claude that her company put there: one for sales proposals and one for engineering conventions. She turns off the first with no trouble. The second won't turn off, so she plans to disable it in her terminal instead.

Both are organization-managed plugins, which are packages of skills, connectors and sub-agents that an owner distributes or approves on Team and Enterprise plans. They were offered in different ways. A plugin that was installed by default can be turned off by a member who doesn't need it. A required plugin can't be turned off or removed.

The engineering plugin is required, so Mei's terminal plan won't work. Required plugins can't be disabled in Claude Code either.